**If I turn streaming off, is the thinking summary guaranteed on Claude Sonnet 5.6?**

*I figured missing summaries were a streaming quirk, so I moved my batch of jobs to plain requests.*

Turning streaming off doesn't help. On Claude Sonnet 5.6 and Claude Opus 5.6, a thinking block's summary arrives only after the reasoning ends. When something cuts that reasoning off, the block has no summary at all. The causes include a refusal, an error, or a limit such as `max_tokens`, and the result is the same for streaming and non-streaming Claude API requests.

Handle these cases through the response's stop reason or the error, and don't rely on summary text being there. Allow for an empty `thinking` field in every response, since one that ends normally can lack a summary too.